**Extra requests to `downloads.claude.ai` from optional features**

A request for the `uv` package manager from `downloads.claude.ai` means that Claude Desktop on third-party (3P) is fetching a program for a Python-based desktop extension. The app can make such requests unless the managed-configuration key `disableAutoUpdates` is set to `true`. A download of remote-session components from that Anthropic host has a different origin: it comes from SSH remote sessions. Both features are optional, so these downloads arise only once the feature is turned on.